**Q: So once the coding agent finishes writing Canopy, it pushes the app live to AWS itself, doesn't it?**

It does not. The Canopy build plan (prompts/canopy/BUILD_PLAN.md in Anthropic's archived anthropics/riv2025-long-horizon-coding-agent-demo repository) states in its build output notes: "Deployment is handled separately via CI/CD - agent only builds the app."

The agent's part is to write the application and make `npm run build` produce static files in dist/. It also writes the AWS CDK infrastructure code and checks it with `npx cdk synth`, which produces a CloudFormation template. Releasing the app belongs to the continuous integration and delivery pipeline, where, according to the plan's technology stack notes, GHA (GitHub Actions) runs `cdk deploy` plus an S3 sync.